**The replacement for a deprecated Zoom Contact Center iOS signature**

Developers checking an iOS Zoom Contact Center integration for deprecated APIs before release have one specific signature to look for. The form to use is:

```
onService:error:detail:description:
```

It supersedes the shorter `onService:error:detail:`, which is deprecated. This warning is listed in the version and drift checks of the Contact Center 5-Minute Preflight Runbook, a file in the partner-built Zoom plugin of Anthropic's knowledge-work-plugins repository.